**Apart from removing tools, what else changes when Claude Code runs with `--restricted`? My usual settings seem to be ignored.**

That's expected. Restricted mode, meant for evaluation harnesses and available in Claude Code v2.1.248 or later, loads only managed settings and whatever you pass with `--settings`. Supply any values you need through that flag:

```bash
claude --restricted --settings ./settings.json -p "query"
```

File access narrows too: the built-in file tools are confined to the working directories plus some of Claude Code's own files. Restricted mode also refuses two things outright, the `bypassPermissions` permission mode and new cloud sessions.